**Q: Syntax for running the PIA skill in privacy-legal? And can it take a PRD?**

In the privacy-legal plugin of Anthropic's anthropics/claude-for-legal repository, the `pia-generation` skill, which writes a Privacy Impact Assessment (PIA), is invoked as `/privacy-legal:pia-generation`. Its argument hint is `[feature name or description]`, so the simplest call names the feature:

```
/privacy-legal:pia-generation "Location sharing feature"
```

It can also be given a link to a PRD (product requirements document):

```
/privacy-legal:pia-generation
PRD: [Drive link]
```

When a PRD is provided, the intake step, where the skill asks the product-team questions, can pull from that document.